**Choosing whether a new agent acts unprompted**

Lucía is setting up her first agent with Claude Managed Agents from inside Claude Code. She wants to know how its tools will be allowed to act, since a colleague wants a second agent that never pauses to ask.

The command is:

```
/claude-api managed-agents-onboard
```

Claude Code 2.1.318 (November 4, 2026) changed its default. A new agent's built-in tools now receive the `auto` permission policy, labeled "Judge risky actions". If Lucía starts from a quickstart template, the template's MCP tools get `auto` as well. The change made the command match the Claude Console.

For her own agent, Lucía does nothing extra and gets `auto`. For her colleague's agent, the way to opt out is to say "run without asking" when using the command. Without that, onboarding on 2.1.318 or later applies "Judge risky actions".